**`cache_control` and turn-scoped system messages**

`cache_control` marks a prompt cache breakpoint in the Claude Messages API, and it isn't permitted on the blocks of a turn-scoped system message (`clear_at: "next_user_message"`, in beta). Once a later user message clears such a message, it is never part of a cache key, so a breakpoint there could never match. Set the breakpoint on the last block of the user turn before it:

```json
[
  {
    "role": "user",
    "content": [
      {
        "type": "tool_result",
        "tool_use_id": "toolu_03",
        "content": "...",
        "cache_control": { "type": "ephemeral" }
      }
    ]
  },
  {
    "role": "system",
    "clear_at": "next_user_message",
    "content": "Request independent reads in one turn."
  }
]
```

The top-level automatic caching field skips turn-scoped messages when choosing its breakpoint.